**Arguments after `cargo run --` must be a complete command**

The arguments following `cargo run --` in the Rust client from the Model Context Protocol (MCP) "Build an MCP client" tutorial are treated as the server command, and they have to be complete. An interpreted server script needs its runtime in front of it, because a Python script is not necessarily executable by itself. When a command cannot be found, give its absolute path or verify that it is available in `PATH`.

```bash
# Correct
cargo run -- python ./server/weather.py
cargo run -- node ./server/build/index.js

# Incorrect
cargo run -- ./server/weather.py
```